Which metric should a developer watch when building a chatbot on Claude whose users expect prompt initial feedback? The need is to gauge responsiveness, meaning how soon the model starts generating after it receives a prompt. Other interactive applications and real-time systems share that need. The metric that indicates it counts the time until the first token (smallest unit) of output is generated, and it is called time to first token (TTFT).